Developers building on Claude through Microsoft Foundry take a different route for three jobs. Fallback is handled with the client-side fallback pattern, since Foundry lacks server-side fallback and its `fallbacks` parameter. User profiles get created on the Claude API, because the `/v1/user_profiles` endpoints are unsupported on Foundry. An app that needs Signing in with Claude is created in an organization on the first-party Claude API, as Foundry doesn't support that feature either.